Midnight in UTC, not in a developer's local time zone, is where both ends of the range belong when profiling an organization's Claude API tokens. The parameters that hold those boundaries are `starting_at` and `ending_at` on the Usage and Cost Analytics API endpoint `GET /v1/organizations/analytics/usage`, sent together with `limit=1000`. Three sets of API rules also affect how such a read is built and interpreted: limits on dates, paging through rows, and the handling of empty results. Reviewing them comes before the first request.